**Q: Am I right that proposed rules we're only monitoring in the regulatory-legal tracker won't trigger reminder pings?**

You're right, for entries typed `watch`. The gap-surfacer skill in Anthropic's claude-for-legal repository uses that `gap_type` for forward-looking items such as an ANPR, an RFI or a proposed rule that isn't final, where no compliance obligation exists today. Those entries get no automatic reminder. They are revisited on two occasions: when the tracker is reviewed, or when an NPRM is logged for the same regulation. The exemption doesn't extend to `comment-decision` entries, the other pre-rule type, which do get a previewed Slack reminder when the comment deadline is within 21 days.